`size` is a mandatory member of each item in a skill's `resources` array in the MCP Skills Extension (SEP-2640, Final, created 2026-04-23). It gives the length in bytes of the file's raw content, the same bytes the `digest` covers. With it, a host can enforce the extension's limits from the entry alone and decide whether a file is worth retrieving. A read whose byte length differs from `size` is a verification failure equivalent to a digest mismatch, whether or not the host computes the digest.